Effort level names in Claude Code are identical on every model, yet a given level does not mean the same amount of work on a different model. After switching models, start again at the default and adjust from there. Do not leave effort on max, since a more capable model may complete the task with less. When a new model arrives, including a newer version of the one in use, revisit existing tasks to see whether lower effort yields the same results, which might make them cheaper.